The Chatamatic plugin for Claude has two components, shown under "What's included" on its Claude marketplace listing. The first is named Chatamatic, like the plugin itself, and it connects to mcp.chatamatic.io. The second is named comment-to-dm, and it is for setting up comment-to-DM and keyword DM campaigns, where DM means direct message.